**Q: I've been keeping everything in memory while prototyping my Zoom integration. My hunch is that production needs durable storage, partly so a repeated webhook isn't handled twice. Am I on the right track?**

Yes. In its recommended production setup, the Team Chat / Chatbot deployment guide of the partner-built Zoom plugin, from Anthropic's knowledge-work-plugins GitHub repository, calls for a persistent store holding three kinds of data. OAuth tokens belong there when you use the Team Chat API. Installation state belongs there when you use the Chatbot API. The third item matches your hunch: idempotency keys for webhooks, which let the app recognize a webhook it has already handled and avoid double-processing it.